`partial_key_hint` is a field of the `BetaAPIKey` object, the description of an API key that the Claude API's beta Disable API Key endpoint returns. It holds a partially redacted hint for the key, or it is `null`. An example value looks like this:

```json
"partial_key_hint": "sk-ant-api03-R2D...igAA"
```

The string is a hint with part of the key redacted, not the complete key.